Every month, Leila sets a calendar reminder to start the flash report and the variance commentary after close, and she sometimes misses it. Claude's scheduled tasks can run recurring finance work like this so that a draft is waiting. She should still check each draft against its export before sharing it.

One question comes first: does her team treat the budget-vs-actuals export as sensitive? Scheduled tasks run when no one is watching, and Claude's safety guidance says not to schedule tasks that access sensitive files. If the team doesn't consider the export sensitive, scheduling is an option. If it does, Leila should skip the schedule and run her saved skill herself after close by typing its name, such as /variance-commentary, in a chat.